Next month a document-chat startup wants to launch two plans on the Claude API: one with standard data retention and one promising customers zero data retention (ZDR). The CTO asks whether anything must be arranged with Anthropic first.

For the ZDR plan, possibly. On certain models, a platform needs ZDR terms before it offers end customers zero data retention in promptable offerings. End customers who get ZDR on those models also require user profiles, the Claude Platform feature that lets Anthropic tell one end customer's requests apart from others. The CTO asks the Anthropic account team two questions: does this apply to the models the startup offers, and by what date must user profiles be set up?

The other plan isn't held up by this. The ZDR terms are not needed to offer any model with standard data retention.